**Q: My custom tool came back from Create Agent with no `permission_policy` at all. I take it the safe default kicks in and it asks before running?**

No, an absent policy means `always_allow`. On a Claude Managed Agents custom tool (an entry with `type: "custom"` in the agent's `tools` array), `permission_policy` is optional, and it can be missing from the response when none was set. Treat a missing field as `always_allow`, and make sure your parser doesn't fail on it.

When the field is present, it is a `BetaManagedAgentsAlwaysAllowPolicy`, a `BetaManagedAgentsAlwaysAskPolicy` or a `BetaManagedAgentsAutoPolicy`. If you expected the tool to ask, its policy needs to be the always-ask type. This applies to the agent returned by `POST /v1/agents`, which is in beta and requires `anthropic-beta: managed-agents-2026-04-01`.